The `client_id_metadata_document_supported` capability is something Model Context Protocol (MCP) clients SHOULD check in an authorization server's OAuth metadata, according to MCP revision `2026-07-28`. It shows whether that server supports Client ID Metadata Documents, where the client ID is an HTTPS URL pointing to the client's JSON metadata. If the capability is unavailable, the client MAY fall back to pre-registration or to Dynamic Client Registration, which is deprecated as of `2026-07-28` but kept for backwards compatibility.